**Why the PHP summarization helpers start with a dollar sign, and what other languages call them**

*Our backend is PHP, a teammate prototypes in Python, and we keep confusing each other about function names in Anthropic's Claude legal summarization examples. Are these the same two functions?*

Yes. The examples define two helpers: one has Claude summarize a document in a single request, and the other splits a long document into chunks, summarizes each with the first helper, and merges the results. The names differ by language.

| Language | Single request | Chunked |
| --- | --- | --- |
| Python | `summarize_document()` | `summarize_long_document()` |
| TypeScript, Go, Java | `summarizeDocument()` | `summarizeLongDocument()` |
| PHP | `$summarizeDocument()` | `$summarizeLongDocument()` |
| C# | `SummarizeDocument()` | `SummarizeLongDocument()` |

Your `$summarizeLongDocument()` therefore corresponds to your teammate's `summarize_long_document()`.